**Q: I was browsing the plugin-dev plugin in anthropics/claude-plugins-official and found a file called agent-creation-prompt.md. What is it for?**

It is a template, titled "AI-Assisted Agent Generation Template", for generating Claude Code plugin agents with Claude's help. You describe the agent you need and send that description to Claude with the agent creation system prompt loaded. You then build the agent file from the configuration that comes back.

The file sits in the examples folder of the agent-development skill, at `plugins/plugin-dev/skills/agent-development/examples/agent-creation-prompt.md`. That skill, which covers creating autonomous agents with AI-assisted generation, is one of seven skills in plugin-dev, a toolkit for developing Claude Code plugins.